A Claude Managed Agents session can stop at a tool call and wait for the application's decision. The reply is either `allow` or `deny`, and it comes from the application's own loop over the session's streamed events. This pausing happens when the agent toolset's permission policy is `auto`, which Go code can set with Anthropic Go SDK 1.72.0 or later.